Unexpected termination, in the Model Context Protocol (MCP) stdio transport, is the case where the server process exits without warning. Specification version 2026-07-28 says the client SHOULD restart it. Because the protocol is stateless, any in-flight requests are simply lost, and the client can retry them against the fresh process. Active `subscriptions/listen` streams must also be re-established after the restart.